The founder of a wedding planning assistant built on the Claude API received three separate timing printouts and still cannot tell which setup to adopt. What a measured latency search (a staged comparison of many speed changes on an eval) hands over is one side-by-side view. It includes both results, which are the fastest eligible setup at no more than today's cost per task and the fastest within the cost limit. It also includes the setups tied with them and the baseline, the current setup. Each entry shows the seconds at the chosen percentile, the second wait if the workload has one (a further delay measure besides the main one), quality, cost per task, and the number of full passes over the eval. The founder can weigh speed, quality, price and depth of evidence in one place.